`parsed_output`, the field that holds the parsed structured result in the Anthropic TypeScript SDK, can be `null` when `betaAutoResumeMiddleware` is in use. That middleware resumes turns that stop early, but the answer may still be cut off at the moment resuming stops. In that situation both `parse()` and a stream's `finalMessage()` give a `parsed_output` of `null`. The exception is a turn in which a complete text block came before the cut-off one.